Three pieces of a community theater's ticketing system need to call Claude through AWS: an always-on chat helper, an internal tool used by staff who log in through the theater's identity provider, and an old email plug-in that cannot sign AWS requests. The developer assumes one credential style must cover all three.

Claude in Amazon Bedrock, which serves the Messages API on the `bedrock-mantle` endpoint, offers three authentication paths, and security requirements decide among them. The chat helper suits a Bedrock service role with AWS-managed keys, the recommended path and the most secure for long-lived access. The staff tool suits an IAM assumed role, which gives identity-federated access with a session of 12 hours at most. The plug-in is the case for a bearer token, which AWS calls an Amazon Bedrock API key. Bearer tokens rank last, because AWS recommends signing with temporary AWS credentials whenever possible.